`disableDeploymentModeChooser`, added to a Claude Desktop managed profile before devices update, prevents an automatic return to the Enterprise Admin Console. The return affects a device that used the console before its profile arrived and whose user hasn't signed out of the app since. Such a device moves back to the console at its first launch on Claude Desktop 2.37337.0 or later. It needs no new sign-in, doesn't ask the user, and moves even if the stored sign-in has expired. `forceLoginOrgUUID` prevents the return only for organizations that the key leaves out.